**There's a `remaining` field on `task_budget` that I've never set. When is it useful, and can it hurt?**

`remaining` is optional and carries the unspent budget over from a prior request. Leave it out and it takes the value of `total`. In the Claude API's task budgets beta (header `task-budgets-2026-03-13`), it lets you pass your own figure forward when you carry a budget across compaction:

```json
{ "type": "tokens", "total": 64000, "remaining": 30000 }
```

It can hurt in one case. If you lower `remaining` while also resending the full conversation history, the model receives an under-reported budget. The countdown of tokens left in the loop then falls faster than it should, and a model such as `claude-opus-5-6` finishes sooner than the budget really allows.